Hikers use a trail guide app in places with patchy signal, and long route descriptions often break off midway. The app saves whatever text arrived. On Claude Sonnet 4.5, it resumed by placing that fragment in a final assistant message. On Claude Sonnet 5.6, the same request returns a 400 error, because the model rejects prefill (a last assistant turn written by the caller) and needs the conversation to end with a user message.

The continuation moves into the user message. The app quotes the saved fragment and asks the model to carry on, for example:

```text
Your previous response was interrupted and ended with `[previous_response]`. Continue from where you left off.
```

The app substitutes the saved route text for `[previous_response]` and sends this as the last message, with the `user` role.